**Aren't "Claude Platform on AWS" and "Amazon Bedrock" the same for images?**

*Both have AWS behind them, so I figured Claude's vision restrictions would be identical. My architect disagrees. Who's right?*

Your architect is. Vision is stable on all three AWS offerings, but the conditions differ:

- **Claude Platform on AWS**: stable, with no platform-specific note for vision.
- **Amazon Bedrock**: stable, with base64 image sources only, a 5 MB cap per image (base64-encoded) and a lower total request size.
- **Amazon Bedrock (bedrock-runtime)**: stable, with the same base64-only rule, 5 MB encoded cap and lower total request size.

If your design depends on URL sources or Files API `file_id` references, neither Bedrock option supports it, and those images would have to be sent as base64.